**`AWS_USE_FIPS_ENDPOINT=true` and the Claude apps gateway**

`AWS_USE_FIPS_ENDPOINT=true` became a trigger for a Claude apps gateway warning in the Claude Code 2.1.359 release of January 5, 2027. The gateway shows the warning at startup. It needs a second condition as well: an Amazon Bedrock upstream that has no `base_url`. The release notes describe the warning for the case where both are true at once.